A platform lead whose team manages long-lived resources with Anthropic's Terraform provider asks whether the project's compatibility check looks only at brand-new setups or also at resources that already exist.

`tfcompat`, in anthropics/terraform-provider-anthropic, covers both. It runs the provider built from the old checkout and the one built from the new checkout through the same four stages:

- `validate`: configurations and a reference to every path
- `fresh`: plans from no state
- `live`: plans over existing state, unchanged and edited
- `destroy`

The `live` stage addresses his concern, since it plans over state that is already there, both left alone and edited.

A narrowing step follows. A workspace that changes several values is split until the finding covers one value, so a report points to a single value instead of a bundle of changes.